**Blocking user and project customizations in Claude Code**

An organization can stop skills, agents, hooks, and MCP servers that come from user or project sources, and keep skills-directory plugins from loading too. The policy accepts `true` for every type, or a subset chosen from `skills`, `agents`, `hooks`, and `mcp`. Plugin installs remain unrestricted without `strictKnownMarketplaces`, and the sideloading CLI flags stay usable without `disableSideloadFlags`, so deploy those alongside it. The managed key is `strictPluginOnlyCustomization`:

```json
{ "strictPluginOnlyCustomization": true }
```